Advance sign-up was required for office hours, whereas a demo was something attendees could simply drop by for between sessions. Both offerings were scheduled to be available throughout the day on May 7, 2026. Anthropic set these arrangements for its event for independent developers and early-stage founders, Code with Claude: Extended San Francisco.